Section 6.2 of a protocol drafted with the clinical-trial-protocol skill, part of Anthropic's anthropics/healthcare repository, sets out when a study drug is stopped for good. The skill's guidance names five permanent discontinuation criteria: Grade 4 toxicity that recurs after a dose reduction; inability to tolerate the lowest dose level; specific life-threatening toxicities, which the protocol has to list; toxicity that fails to resolve within the maximum hold period; and a decision by the participant or the investigator.